An agent loop that swaps in a different tool set on turn five has edited the history that its earlier `thinking` blocks depend on, and those blocks stop being valid. The same outcome follows when the loop rewords its `system` prompt or changes a message that precedes a block. A block remains valid only as long as the `system` prompt, `tools`, and messages ahead of it are left as they were. On the Claude Messages API, this behavior is named preserved thinking.